**Q: I want Claude to build my game's whole Xsolla shop from beginning to end, and the Xsolla AI Toolkit has eight skills. I'm guessing shop-setup is where I begin?**

Yes. In the Xsolla AI Toolkit plugin for Claude, shop-setup is the orchestrator and entry point for building a complete Xsolla Headless Shop. Its description says "START HERE" for any request to build a shop end to end. An Xsolla Headless Shop, as the plugin's listing describes it, is an AI-assembled storefront made from three parts: Login, the Store API and the Headless Checkout SDK. Other skills in the plugin, such as login-setup and headless-checkout-integration, each address one narrower piece of that work.